**Players waiting on the innkeeper**

In a text adventure game, characters' lines stream from `claude-sonnet-5` on the Claude API. Players never see the model's reasoning, yet the game sits through a stretch of it before the innkeeper's first word arrives. The developer wants quicker dialogue and hopes for a smaller bill too.

Setting the thinking `display` value to `"omitted"` delivers the first wish only. Thinking is the work Claude does before it answers, and `display` controls how much of it comes back. With `"omitted"`, the API sends no thinking text ahead of a streamed answer, so the innkeeper's line can start sooner. The speed gain applies to streams. Cost stays put, because the full thinking is billed with any `display` value, whether the game shows a summary or hides it.